**The `cursor` field of `notifications/events/heartbeat` in MCP**

The `cursor` in `notifications/events/heartbeat`, the push-stream keepalive of the Model Context Protocol Events extension (SEP-3415, created 2026-10-05), is the position that the server has checked up to. The client's persisted cursor therefore advances even when no events match. Event types without replay support send `null`. On Streamable HTTP the heartbeat is an SSE `data:` frame, because the SSE comment form (`: keepalive`) cannot carry cursor state.

```json
{"jsonrpc":"2.0","method":"notifications/events/heartbeat","params":{"cursor":"historyId_99850","_meta":{"io.modelcontextprotocol/subscriptionId":1}}}
```